Oleg has just saved a role that should give his data science group access to an Anthropic-issued program. Before announcing it, he considers messaging several colleagues and asking each to try it out. Claude Enterprise has two settings pages that let him confirm the setup himself.

The first is Organization settings > Grants. A grant is the program Anthropic issued to the organization, and each one has a section on this page listing its requirements. These depend on the grant, with data retention and a member cap as examples. The second is Organization settings > Roles, where the custom role that Oleg edited shows "Grant role." If the role shows "Grant withheld," or the Grants page shows "Action required," the grant isn't in effect for a role or is on hold, and the unmet requirements on the Grants page need fixing.